**Q: I'm new to this, so bear with me. If I give the Genius Council plugin a decision, do I have to read ten opinions every time? And are they generic advice?**

According to its Claude marketplace listing, the answer to both is no. Genius Council, made by Lex from SigmaStudioz, has a council of ten named problem-solving habits, but a member is seated, meaning it gets to contribute, only when its habit or way of working changes the answer on the facts you supplied. A member whose habit would leave the answer unchanged is not seated. As for generic advice, the listing says that each seated member's take is built on the supplied numbers, so the figures you provide are the basis for what you read.